While planning a comparison of model settings, a graduate student decides to skip testing thoroughness levels whenever extended reasoning is off, guessing that the two are one control. The sweep guide in the eval-audit-and-sweep skill, from the "Picking the Right Model" workshop at Code with Claude, treats them as independent knobs and crosses them fully. Effort, sent as `output_config.effort`, is a behavioural signal: it shapes how proactively the model explores, gathers context and invests in thoroughness, and it applies whether or not thinking is on. Thinking, sent as `thinking: {"type": "adaptive"}`, toggles the extended-thinking block. Since effort still applies when thinking is off, the student's grid should pair every effort value with both thinking states. In the guide's early 2026 grid, that full crossing covered `claude-sonnet-4-6` and `claude-opus-4-7`.